Leaving a skill reference at just `type` and `skill_id` means `"latest"` in Claude Managed Agents (beta), for Anthropic's pre-built skills and for your organization's custom skills alike:

```json
{"type": "custom", "skill_id": "skill_abc123"}
```

To request one specific version number instead, add the optional `version` field to the entry in the agent's `skills` array. That field is accepted on `"anthropic"` references as well as `"custom"` ones.